A folder full of call transcripts can be turned into a set of themes, backed by counts and by quotes from the calls, using Claude Cowork. Someone on a sales team who wants to see which topics recur across many conversations would use the skill built for this clustering. Its name is /call-summary, and it comes with the Sales plugin for Cowork.